**A local MCP server that needs no OAuth and works offline**

Some integrations for Claude Desktop should arrive with every dependency included, keep working offline, and skip OAuth altogether. A locally run MCP server packaged as a desktop extension has all three properties: its dependencies travel inside the archive, it works without a connection, and OAuth is not required. The package format is the MCP Bundle, abbreviated MCPB, which uses the `.mcpb` file extension.